A high school teacher runs an after-school writing club and wants each member to set up a personal Claude account on their phone for brainstorming stories. Most of the members are sixteen or seventeen, and she wonders whether they can sign up.

They cannot. Anthropic requires all users to be at least 18 years old to create and use a Claude account. The rule covers both steps: making the account and using it afterward. A seventeen-year-old club member does not meet it, while a member who has already turned 18 does. In the Claude mobile app, a person whom the device's app store (App Store or Play Store) identifies as under 18 may see a message about the minimum age requirement and be unable to create an account or sign in.